A conference-planning platform has one agent that hands out work to others. A planner types a casual question about venues in three cities, and the developer assumes that nothing large can happen unless someone explicitly requests it.

Self-hosted Claude Managed Agents 0.20.0 changed that for one kind of agent. If an agent's `multiagent` type is `multiagent_20261001`, it can begin a workflow run by its own choice, with no one asking for it. A single run can start up to 1,000 agents. Dynamic workflows are also on by default in 0.20.0, so the upgrade alone makes this possible.

The developer has two options. She can leave workflows on and limit what a run spends, or set `workflows.enabled` to `false`. Turning them off also protects rollback, because after the first run, rolling back means restoring a backup and losing later writes.